**Practice-level and matter-level runs of `/policy-redraft` compared**

The `/policy-redraft` skill, part of the regulatory-legal plugin in Anthropic's anthropics/claude-for-legal repository, drafts proposed policy changes. Every run opens by loading the practice-level file `~/.claude/plugins/config/claude-for-legal/regulatory-legal/CLAUDE.md`, which contains the policy library index and the practice profile. Its `## Matter workspaces` heading decides whether work is organized by matter, where each matter has its own folder and its own `matter.md`.

| State | What the skill tells Claude to do |
|---|---|
| `Enabled` is `✗` (the default for in-house users) | Use practice-level context; the matter machinery stays invisible. |
| Enabled, with no active matter | Ask which matter the work is for, and have the user run `/regulatory-legal:matter-workspace switch <slug>` or say `practice-level`. |
| Enabled, with an active matter | Load that matter's `matter.md` for context and overrides, and write outputs to the matter folder. |

The matter folder has this path:

```
~/.claude/plugins/config/claude-for-legal/regulatory-legal/matters/<matter-slug>/
```

Matters are kept apart from one another. Claude is never to read the files of a different matter unless `Cross-matter context` is `on`.

Other requirements hold in all three states. The gap, the current approved policy text and the rule text are all mandatory inputs, and when one is absent Claude is to ask the user for it instead of inferring it. The deliverable is always a Policy Redraft Memo, saved as a new file named `[policy-name]-proposed-redraft-[YYYY-MM-DD].md` or placed in the matter workspace. It is never written over the policy document, so a file such as `[policy-name].md` stays as it was. The skill gives the reason in its first guardrail: "This is a PROPOSAL, not an edit."